A degenerate policy, in an eval for a Claude API application, is a strategy that scores well without doing the task, such as "do nothing". Grader design has to ensure that partial credit and penalties never make such a policy the optimal one. The condition to watch for is penalties for trying and stumbling that outweigh the reward for succeeding. Under that scoring, inaction wins.